**I want users to authorize my app against the Zoom REST API. Where can I see working OAuth code, and where are the API docs on GitHub?**

Start with two official samples from the REST API group of the Zoom repository list that the Zoom plugin in Anthropic's `knowledge-work-plugins` repository maintains. `zoom/oauth-sample-app` is an OAuth sample written in Node.js, and `zoom/user-level-oauth-starter` is a starter for user-level OAuth. As for documentation, the repository named simply `api`, at `github.com/zoom/api`, holds the API v2 documentation. These are distinct from Zoom's Server-to-Server OAuth samples, whose names begin with `server-to-server-`.